**I'm new to the Zoom API. Which calls make a reasonable first test run, and in what order?**

The example in the testing guide of the Zoom plugin, a partner-built Claude plugin in Anthropic's knowledge-work-plugins repository, creates a meeting, fetches it, and deletes it. Each step goes through `testAPICall(name, fn)`, the guide's helper that awaits a call and logs "Pass" or "Fail":

```javascript
await testAPICall('Create meeting', () => 
  createMeeting({ topic: 'Test' })
);
await testAPICall('Get meeting', () => 
  getMeeting(meetingId)
);
await testAPICall('Delete meeting', () => 
  deleteMeeting(meetingId)
);
```

The order is `createMeeting` first, `getMeeting(meetingId)` second and `deleteMeeting(meetingId)` last. Every step is awaited, so the three calls run one after another.